**Syntax for giving an agent subagents in the Anthropic Terraform provider?**

Set the `multiagent` argument on `anthropic_beta_agent`, the Claude Managed Agents resource that calls a beta API. Its value is an object with exactly one key, the dated type name `multiagent_20261001`:

```hcl
multiagent = {
  multiagent_20261001 = {
    subagents = {
      enabled = {
        predefined_agents = [
          { agent = { id = anthropic_beta_agent.researcher.id } },
        ]
      }
    }
  }
}
```

That type lets an agent hand work to subagents, start workflow runs, and consult an advisor model. Three settings match those abilities: `subagents`, `workflows`, and `advisor`. All of them are nested inside the `multiagent_20261001` object, never placed beside it. In the example, `predefined_agents` lists the agents that this agent can delegate to.